**We call Claude from services in several languages. What's the accessor for cached-token reads in each SDK?**

The underlying Claude API field is `cache_read_input_tokens` on the response's `usage` object, which counts the prompt tokens served from the prompt cache for that request. Its spelling follows each SDK's conventions:

| SDK language | Accessor |
|---|---|
| Python, TypeScript, Ruby, Rust | `response.usage.cache_read_input_tokens` |
| PHP | `$message->usage->cacheReadInputTokens` |
| Go, C# | `resp.Usage.CacheReadInputTokens` |
| Java | `.usage().cacheReadInputTokens()` |

Python, TypeScript, Ruby and Rust keep the snake_case name. PHP uses a camelCase property, Go and C# capitalize both parts, and Java exposes the value through method calls.